**Annotated Timeline: A Report-Writing Session in Claude Managed Agents**

This log follows the events an application posted to `POST /v1/sessions/{id}/events` during one Claude Managed Agents session on Claude Haiku 5.5, a model that supports `system.message`. Of the six sendable types, five begin with `user.` (`user.message`, `user.interrupt`, `user.tool_confirmation`, `user.custom_tool_result`, `user.define_outcome`); the sixth, `system.message`, supplies privileged system-level context.

**09:00, `user.message`.** The analyst asks for a quarterly sales summary.

**09:02, `user.interrupt`.** The agent is running on the wrong quarter, so the application interrupts it and follows with a corrected `user.message`.

**09:05, rejected.** The agent has called a custom sales-data tool, and the session is idle with `stop_reason: requires_action`. The application sends a `system.message` together with a `user.message`. While tool events are pending, that pairing is refused, as a lone `system.message` would be. (With async tools, a `system.message` may follow a `user.message` in the same request; this session does not use them.)

**09:06, accepted.** The application resends, with the `user.custom_tool_result` first and this event trailing it in the same request:

```json
{
  "type": "system.message",
  "content": [
    {"type": "text", "text": "The user's current timezone is America/New_York."}
  ]
}
```

Its `content` list holds a single text item, within the allowed range of 1 to 1000. In the Python SDK, the object goes in the `events` list of `client.beta.sessions.events.send(session.id, events=[...])`.

**09:15, `user.define_outcome`.** With a draft in hand, the analyst starts an iterate loop in which the work is graded against a rubric.